Step 9.4 of the fictional Acme Insurance manual (desk_agent eval, Anthropic's claude-cookbooks) handles three special line types on a repair estimate. Aftermarket (custom) equipment lines are paid up to $1,000 in total, or in full when a custom equipment schedule is in effect (EXCL-10). Supplement lines sent after the work was finished, with no supervisor approval on file, are re-priced under items 1 to 5 of the step and then paid up to $500 in total; supplements requested before the work and approved count as ordinary lines. Sublet lines with an invoice on file are paid as billed.